**Q: We pinned Opus 4.1 for Claude Code on Microsoft Foundry ages ago, and now we get a warning about it. Is our config broken?**

The warning is expected. In Claude Code 2.1.332 (November 25, 2026), three models started counting as retired on Microsoft Foundry: Claude Sonnet 4, Opus 4 and Opus 4.1. That change had two effects. A pin to any of the three now warns that the model was retired, which is the message you're seeing. Step-downs, where Claude Code moves to an older model, also stop above those three, so Claude Code doesn't step down onto them. The change was specific to Microsoft Foundry.